Losing Claude's latest response, plus background results that were ready to send, is the price of a tool error that escapes an async tool loop on the Claude Messages API. Two cases trigger it: a quick tool, one that is answered immediately, raises an error, or a slow tool meant to run in the background never gets started. In both cases the application should catch the error, keep the loop running, and reply to the call with a `tool_result` block whose `status` is `failed`.